**I'm new to the Claude for Manufacturing plugin. If one of our machines stops, do I need a special command to get the diagnosis into tomorrow's report, or can I just say so?**

You can just say so. The plugin's breakdown-to-next-report skill is meant to be picked up when someone says "run the breakdown chain," "a machine went down," "diagnose this and get it into the report," or "breakdown to next report." Any of those phrases points to the chain that diagnoses the breakdown and folds the result into the next production report. This fits the plugin's general approach, which its README puts as describing what you need so that the right skill picks it up.